Suppose an agent needs an extra tool, or a revised system prompt, halfway through a conversation held in a message thread (beta) on the Claude Messages API. A continue request cannot deliver the update, since it returns a 400 if it includes either field. The way forward is to take every message from the application's own copy of the conversation and send them all, with the updated `tools` or `system`, in a create request. That request begins a new message thread.